Five Compliance API activities report changes to a Claude Enterprise MCP tunnel, and an organization should alert on all of them. `tunnel_certificate_added` and `tunnel_certificate_revoked` mean that a certificate authority (CA) was added or revoked. `tunnel_token_minted` and `tunnel_token_revoked` mean that a token of either kind, connect or setup, was created or revoked. `tunnel_archived` means that a tunnel was archived. These records require the Compliance API to be turned on.